How much you remove after administering a Claude Console organization from the `ant` CLI depends on your profiles. One administrator has already reactivated an everyday profile and has no use for the admin credential next session; revoking that profile's tokens and deleting its credential is done with `ant auth logout --profile admin`, using the profile's own name. Another has only the profile from the `org:admin` sign-in, which would otherwise stay active. That person revokes the tokens server-side and wipes all profiles and credentials with `ant auth logout --all`.